Kyle Jiang, Lead AI Architect, AI Apps & Platform at Klaviyo, commented on Claude's Explore page, where coworkers share artifacts (things made by describing them to Claude), in Anthropic's December 9, 2026 announcement. He said: "Explore has meaningfully helped us search and manage artifacts across the enterprise. Klaviyos can now easily find useful dashboards and custom tools created by other teams and build their own versions instead of starting from scratch."